**Vault auth to my MCP server is failing. The credential's URL has a trailing slash and the agent's doesn't, so I figure that's the mismatch. Right?**

The slash isn't the problem. According to the launch-your-agent skill's troubleshooting list, vault MCP authentication in Claude Managed Agents fails when the credential's `mcp_server_url` doesn't point at the same server as the agent's `mcp_servers[].url`. Case and a trailing slash are ignored in that comparison. Three differences do break the match: a different path, a different subdomain, or a non-default port. The skill's API reference gives a path example, noting that `…/sse` and `…/mcp` will not match. Compare those three parts of your two URLs.